# InHeat Control: an overview of the Claude plugin

InHeat Control is a plugin on the Claude marketplace, listed at claude.com/marketplace/plugins/inheat-control, where an "Add to Claude" link installs it. Its listing summarizes it in these words: "InHeat Control for Claude: ask about the buildings, apartments and controllers you manage in InHeat Admin. Read-only. For InHeat customers in the European Union."

That summary sets out a purpose and two limits. The purpose is question answering: someone who looks after buildings, apartments and controllers in InHeat Admin can put questions about them to Claude. The first limit concerns access, since a read-only plugin looks information up and does not change it. The second concerns audience, because the plugin is offered for InHeat customers who are in the European Union.

Three components are packaged in the plugin:

1. A connector named Inheat Control.
2. A skill named "control".
3. A command written `/project-health`.

The connector is the part that links Claude to an outside address, and that address is `ai.inheat.hu`. Its name differs slightly from the plugin's. In the list of included components the connector appears as "Inheat Control", with a lowercase h, while the plugin as a whole is titled "InHeat Control", with a capital H. A user who sees both spellings is looking at the plugin and at one of its three parts.